# Five mistaken beliefs about Claude access on Amazon Bedrock

Each claim below concerns the `bedrock-runtime` endpoint, and each is wrong.

**"With data retention switched off, Claude Opus 5.6 simply runs without it."**
Bedrock rejects the request when retention is off and the account hasn't been confirmed for zero data retention. The fix is to turn on 30-day retention: find the model's card in AWS's Anthropic model cards and follow the instructions on it.

**"Zero data retention through Enterprise Frontier Safeguards needs an S3 bucket."**
A customer eligible for Enterprise Frontier Safeguards on Amazon Bedrock can qualify for zero data retention on its own use of Claude Opus 5.6 with no Amazon S3 bucket. Two checks remain. Confirm with AWS that zero data retention is active on the account before you count on it, and if a bucket is connected already, ask AWS whether it receives data from this model. The Cyber Verification Program sets requirements of its own.

**"GovCloud customers must configure Enterprise Frontier Safeguards to reach Opus 5.6."**
Eligibility is the condition in AWS GovCloud (US), and no setup is involved. Claude Opus 5.6 is available there solely with zero data retention. Put the question of your account's access to your AWS account team.

**"Every Bedrock customer can call Claude Mythos."**
Claude Mythos 5.2 and Claude Mythos 5.1 are restricted to organizations verified through Anthropic's verification programs, such as the Cyber Verification Program.

**"The short inference profile ID is the only accepted way to name a profile."**
An inference profile ID, such as `us.anthropic.claude-opus-5-6`, can be replaced by the profile's full ARN. The pattern is `arn:aws:bedrock:{region}:{account-id}:inference-profile/{inference-profile-id}`, which for this example in `us-west-2` gives:

```text
arn:aws:bedrock:us-west-2:{account-id}:inference-profile/us.anthropic.claude-opus-5-6
```